**Decision Guide: Does This Launch Need a Feature Risk Assessment?**

The `feature-risk-assessment` skill in the `product-legal` plugin (Anthropic's claude-for-legal repository) writes a deep assessment of a single feature. Its own guidance is that most launches don't need one. The launch review covers a launch broadly, and the deep assessment is for the 10% of cases where "PIA done, shipped" is the wrong level of scrutiny, such as a children's product, a novel AI feature, or something a regulator is actively examining. (The PIA is the privacy document for a feature.)

Five yes-or-no questions settle the matter:

- Did the launch review find a pattern missing from the calibration table, the plugin's record of what the company blocks and what it waves through? Such a pattern counts as novel.
- Did the launch review find something in the "usually blocks" category?
- Did the general counsel (GC) or leadership ask "what's the risk here" and want more than a one-liner?
- Is the feature in an area with active regulatory attention: AI, children, biometric or health?
- Is someone outside legal worried, and would a structured answer help?

**All five answers are no.** The launch review is enough. The skill's instruction is "Don't generate paperwork for its own sake."

**At least one answer is yes.** Run the assessment. The skill is meant for use when a user says "deep dive on this risk", "risk assessment for [feature]" or "what could go wrong with", or when the `launch-review` skill flags a novel issue.

A second decision arises inside the document. The regulatory landscape section appears only if a regulator is actively interested in the space. When included, it names the regulator and what it has recently said or done, describes how the feature would look to that regulator, and weighs whether the company would rather the regulator hear about it directly or from a headline.